Omar listed his spreadsheet-cleanup plugin in Anthropic's directory before the developer portal existed. It is still there, but he tracks adoption by counting thank-you emails, and he wonders whether ignoring the newer portal will get the plugin removed.

A listing submitted before the portal existed stays as it is. Moving it to the developer portal at claude.ai/directory/manage is how Omar gets what the portal adds:

- New versions that the directory scans and, once they're published, serves to people who have his plugin
- A status for each submission
- Usage figures for a published plugin

If he submitted through the earlier Claude Console form, the move starts at **Plugin submissions** in the Console. He either withdraws and resubmits, or, when no **Withdraw** button is shown, emails `directory@anthropic.com`.